# Stored and resolved settings for Claude Tag Slack channels compared

A Slack channel set up for Claude Tag can store a setting itself or inherit it from a settings level above it. The Claude API's beta Slack Channels endpoints can report either view, and the `include_inherited` parameter chooses between them.

| Get Slack Channel read | Default | `include_inherited=true` |
|---|---|---|
| What `settings` holds | What the channel itself stores | What applies in the channel once the levels above it are taken into account |
| What `sources` holds | The settings level each value comes from | The settings level each value comes from |

The two reads of the Get Slack Channel endpoint look like this:

```
GET /v1/organizations/claude_tag/slack_channels/{id}
GET /v1/organizations/claude_tag/slack_channels/{id}?include_inherited=true
```

In the default read, a null setting is one that is not set on the channel and is inherited. The resolved read depends on the higher levels, and when one of them could not be read, the request fails with 503 instead of resolving against it.

Because `sources` is present in both reads, it is the field that separates a channel's own value from an inherited one. A caller makes that distinction from the source of the value, not from whether the value is null.

The List Slack Channels endpoint, GET `/v1/organizations/claude_tag/slack_channels`, accepts the same parameter. With `include_inherited=true`, every listed channel's `settings` shows what applies in that channel, and an unreadable settings level again leads to a 503. Pagination adds a condition: a `page` cursor resumes only a request that carries the same `include_inherited` value, so a caller cannot switch views partway through the pages.